Under the citation rule of the breakdown-diagnosis skill in Anthropic's Claude for Manufacturing plugin, "A candidate with no citation is a guess, and is labelled as one." Such a candidate cause is not left out, since the rule holds that an experienced hunch is worth stating. It is marked as reasoning rather than evidence, which tells the technician that it came from none of the skill's five evidence sources: close-out notes, the sensor window, maintenance history, photos and the manufacturer's manual.